Results that don't fit on one page arrive in several from Claude Platform's beta Usage and Cost Analytics API. From curl, repeat the original request with its parameters unchanged, append the cursor, and stop once `has_more` is no longer true:

```
GET /v1/organizations/analytics/cost?starting_at=<start>&limit=1000
GET /v1/organizations/analytics/cost?starting_at=<start>&limit=1000&page=<next_page>
```

The `ant` CLI and the SDKs handle this themselves. PHP does it through `pagingEachItem()`, and Ruby through `auto_paging_each`.